To tally spending per squad, a ferry-timetable company points every engineer's coding assistant at a relay server that it runs itself. The company uses Claude Enterprise with its own encryption key, and the developer who builds the team's dev container wonders whether that key reaches the operational data that the tool reports.

It doesn't. Customer-managed encryption keys (CMEK) let an organization encrypt Claude data under its own key, but when Claude Code connects through an LLM gateway or proxy, meaning a custom `ANTHROPIC_BASE_URL`, CMEK does not apply to Claude Code's operational telemetry.

Claude Code has a switch for turning that telemetry off. The developer sets the `DISABLE_TELEMETRY` environment variable to `1` in the container's startup script, beside the line that sets the relay's address:

```bash
export DISABLE_TELEMETRY=1
```